**`claude-button` as the class that site rules must skip**

`claude-button` marks the element that displays a Claude button, the sign-in or Linked billing control in Claude Platform OAuth (beta). Carrying the class doesn't shield the element from the rest of the page's CSS. A rule in the app's own style sheet, for instance one written for `.nav a`, can override the button's styles. The result no longer matches the reference picture or the specified colors and sizes. Such a rule has to be written so that it passes over any element with the `claude-button` class.